**Two AWS offerings, one Terraform provider. Do they behave alike?**

*One team here uses Claude Platform on AWS and another uses Claude Managed Agents on Amazon Bedrock. Both are AWS, so I planned one shared Terraform module.*

Treat them separately. When the Claude Platform Terraform provider (`anthropics/anthropic`) launched in beta on December 3, 2026, the two had different coverage:

- **Claude Platform on AWS:** many of the provider's organization and Claude Managed Agents resources, a set that includes things like workspaces, service accounts, environments, and vaults. "Many" isn't all, so check each resource. Claude Models on Google Cloud (Anthropic managed) was described the same way.
- **Claude Managed Agents on Amazon Bedrock:** agents, memory stores, and memories.

A shared module should stick to resources that you've confirmed on both.